A crossword-clue generator in Go has printed Claude's clues live for months. Version two adds a dictionary function that the SDK should call automatically, and the developer hopes to reuse the existing request struct unchanged.

The Claude API Go SDK keeps the two styles in separate namespaces with separate request types. Plain streaming is non-beta: the call sits under `client.Messages` and takes `anthropic.MessageNewParams`. Streaming with the tool runner, which builds each message and runs its tool calls, is beta: the call sits under `client.Beta.Messages` and the request is a `BetaMessageNewParams`.

```go
// plainParams: anthropic.MessageNewParams
stream := client.Messages.NewStreaming(ctx, plainParams)
defer stream.Close()

// betaParams: BetaMessageNewParams, tools: []anthropic.BetaTool
runner := client.Beta.Messages.NewToolRunnerStreaming(tools,
    anthropic.BetaToolRunnerParams{BetaMessageNewParams: betaParams, MaxIterations: 5})
```

So the dictionary feature needs its request written as the beta type, while clue generation without tools can remain on the non-beta call.